Callers to a hotel chain's booking assistant notice every pause, so Yusuf runs his main request in the quicker inference mode. He asks whether a backup model, tried after a policy decline, will run quickly too.

In the Claude API's beta Messages API, each entry of the `fallbacks` list on `/v1/messages` has an optional `speed` field that takes `"standard"`, `"fast"` or null. With the `server-side-fallback-2026-07-01` beta header, these rules apply. If the entry leaves `speed` out, the attempt runs at `fast` speed only when two things hold: the request sets `speed` to `fast`, and the organization can use fast mode on the entry's `model`. Otherwise, or when the field is set to `null`, the attempt runs at `standard` speed.

Yusuf should note that omitting the field and sending `null` differ. This entry always runs at `standard`:

```json
{ "model": "<substitute model>", "speed": null }
```